For a radio station's playlist planner, a developer wrote a small streaming parser instead of using the Claude SDK. It creates a block only once some text has arrived. Thinking blocks that never received text vanish before the turn is saved.

Such a block is complete as it stands, because its `signature` holds Claude's reasoning in encrypted form:

```json
{ "type": "thinking", "thinking": "", "signature": "..." }
```

On a model with preserved thinking, such as Claude Haiku 5.5, the damage depends on how many are lost. Dropping every empty-looking block means Claude loses that reasoning. Dropping only some opens a gap, which invalidates the thinking that follows it.

Switching to the SDK's stream helpers solves the parser problem, since they keep thinking blocks that got no text. Any later filter that skips "empty" thinking needs removing as well.